A team that needs a structure for its ActVox workspace can have one proposed from Claude on the basis of an interview about how the team works. Nothing in the proposal is built until the user has answered yes. The slash command in the ActVox plugin that runs this sequence of interview, proposal and build is /actvox-setup.